**Q: With LZ Virtual Mail connected to Claude, I can look for a letter by what's written in it, not only by who sent it. Is that right?**

Yes. LZ Virtual Mail, the Claude Marketplace listing for LegalZoom Virtual Mail, lets you find postal mail by sender, recipient, date, status, tag or content, so a search on what the item says is one of six options. You can also ask Claude about new or unread mail and search for specific items. Once you locate a scanned document, Claude can read it or summarize it for you. A LegalZoom Virtual Mail account is required, and some features depend on your account, plan, verification status and the actions available for each item.